**Simplest way to grade the entities Claude extracts? "The Moon" vs "Moon" keeps counting as a miss.**

Normalize names first, then compare sets. The Claude Cookbook knowledge graph guide does this in Python: `norm` lowercases and strips a name, then looks it up in `ALIASES`, a dictionary mapping variants to the names in the hand-labeled gold set. `prf` computes precision (the share of predicted names that are correct), recall (the share of gold names found) and F1 (their combination), returning 0.0 where a denominator would be zero.

```python
def norm(name: str) -> str:
    lower = name.lower().strip()
    return ALIASES.get(lower, lower)

def prf(predicted: set, gold: set) -> tuple[float, float, float]:
    tp = len(predicted & gold)
    p = tp / len(predicted) if predicted else 0.0
    r = tp / len(gold) if gold else 0.0
    f1 = 2 * p * r / (p + r) if (p + r) else 0.0
    return p, r, f1
```